Code copied from a sister project drives a car-wash chain's booking assistant. It calls `$client->beta->messages->toolRunner()` so that Claude can check free slots, and it passes a `StructuredOutputModel` class to get each booking back in a fixed shape. The new deployment goes through Microsoft Foundry, with Amazon Bedrock as the fallback plan.

Both pieces need rewriting for either platform. Through at least version 1.22.0 of the Anthropic PHP SDK, the Microsoft `Foundry\Client` and the Bedrock `MantleClient` have no `->beta`, and the beta tool runner sits under that property. They also don't take `StructuredOutputModel` classes, the SDK's structured output helpers.

The features themselves remain within reach. With these two clients, tool use runs through the manual tool loop, written in the app's own code in place of the runner. Structured output is requested with a raw schema in place of a class.